**Showing "working" too early**

A travel site's agent compares fares across many routes in a background job. The spinner says "working" the moment the job is announced, yet nothing happens for a while, and testers report it as a hang.

In Claude Managed Agents (beta), that job is a workflow run: the server executing a program the agent wrote to run many agents. `workflow_run.created` only says the agent started it. `workflow_run.status_running` marks the start of actual work and can come a while later. It arrives again each time the run resumes after a pause at the session's budget.

Two cases need care. A run that starts idle might send `workflow_run.status_idle` first. A resume after an interrupt might not send `workflow_run.status_running` at all, so the interface shouldn't depend on seeing it then.